**If my policy check has a bug, the mod gets blocked, right?**

*I wrote a Claude Code policy mod that inspects other mods in a `plugin.register` hook. I assumed an exception in my hook means the mod under review is rejected.*

It's the reverse. The `plugin.register` event fires each time another mod is about to load, and your hook decides whether it may. If that hook throws, or runs past its time limit, Claude Code skips the hook. The check fails open: the mod you were examining loads. A bug in your policy code can therefore let through a mod you meant to stop. For the throwing case you can fail closed by attaching a `.catch` handler to the hook, but don't depend on that handler when the check exceeds its time limit.